**One script that brings the project up**

The bike-share dashboard has a web server, a test suite and a linter, each launched with its own command. Its maintainer has been pasting those commands into the chat by hand whenever Claude picks the work up in a fresh context window, meaning a new session without the earlier conversation.

A convenience tool solves this. In workflows that run across multiple context windows, encourage Claude to create a setup script, for example `init.sh`, that gracefully starts servers and runs test suites and linters. The benefit Anthropic gives for current Claude models is that the script prevents repeated work when Claude continues from a fresh window.

```text
Create init.sh so that it gracefully starts the dashboard server,
runs the test suite, and runs the linter.
```

The first context window, where Claude sets up the project's framework, is a natural time to request it.